**Adding a call record to the sample custom tool loop**

Tools that are unsafe to repeat need a lasting record in a Claude Managed Agents session with async tools: each call's event ID saved before it starts, and its result saved before it is sent. Developers who build on the Python or TypeScript sample must write this part themselves. That sample, "Reference: Custom Tool Loop", is compatible with async tools but stores neither item, so it suffices unchanged only where repeating a tool does no harm.